**Managed-agent cookbooks in Claude for Legal**

A managed-agent cookbook is a template in the Claude for Legal repository, stored under `managed-agent-cookbooks/<slug>/`. Each one holds an `agent.yaml`, depth-1 subagents and steering examples for headless deployment, and it references the same system prompt and skills as its plugin counterpart. The script `scripts/deploy-managed-agent.sh` turns a cookbook into a deployment in four steps: it resolves file references, uploads skills, creates leaf-worker subagents, and POSTs the orchestrator to `/v1/agents`.